**Seeing token usage for one Claude model only**

An organization that runs several Claude models may want consumption figures for just one of them. Anthropic's Admin API can narrow its usage report at request time: name the wanted model IDs in a list and send them to `https://api.anthropic.com/v1/organizations/usage_report/messages` with an Admin API key (`sk-ant-admin...`). The query parameter that carries the list is `models[]`, with the square brackets as part of its name. In a Python params dictionary for the `requests` library, the entry looks like this:

```python
"models[]": ["claude-sonnet-5-5"],
```